Creating, adding, verifying, and attaching a Google Cloud KMS key come second on Claude Models on Google Cloud (Anthropic managed). First, your Anthropic account representative has to turn the capability on for your organization; only then do you proceed, with the Console steps done in the Claude Console. This capability is CMEK, or customer-managed encryption keys. A second data-handling option also depends on asking ahead: zero data retention (ZDR), which is provided on request.